Someone who wants Claude to help with Instagram content and marketing can find a plugin for that work in the Claude marketplace. The package pairs skills aimed at Instagram tasks with a connector that reaches the address api.saypage.ai. Its name is Saypage, the connector carries the same name, and the listing from which it can be added to Claude sits at claude.com/marketplace/plugins/saypage.